A field engineer often works over a slow hotel connection. The Claude Code plugin she needs is a small folder inside an enormous company repository, and she dreads downloading all of it for a few files.

The marketplace maintainer can help by listing the plugin with a `git-subdir` source, which names a repository in `url` and the plugin's folder in `path`:

```json
{
  "name": "formatter",
  "source": {
    "source": "git-subdir",
    "url": "https://github.com/your-org/monorepo.git",
    "path": "tools/formatter"
  }
}
```

With this source, a plugin in a large monorepo can install without downloading most of the repository's other files. Two conditions must hold: the URL is `https` or SSH, and the git host supports partial clones. The maintainer should confirm both before promising her a small download.